**Redoing every security status for the new year**

Each January, the developer of telescope-control software removes the company's security statuses in claude.ai and enters them fresh. Since the last round, the organization has moved to data-handling settings that do not allow written answers, and the old entries show no notes, so removal looks harmless.

These entries are attestations on the Security posture page, each recording how the organization stands on a security control. One made before the comment-blocking settings applied might have a hidden comment: a written answer that is still stored but not displayed.

Clearing the attestation deletes that comment. Attesting again can delete it too, if the save is not refused; the page usually refuses, but not always. If the company might need those comments, the developer should contact its Anthropic account team before clearing or re-attesting.